Anthropic's Claude on Google Cloud page, which presents the offering for running Claude models on Google Cloud, names four use cases. In the order listed, they are AI agents, coding, customer support, and financial analysis. Each comes with a short description of what Claude does in that area and a link to learn more.